A head of engineering at an online retailer had held off on moving product-description work to bulk processing because the feature was still in beta. In late December 2024 he checked again, this time also asking about the cloud platforms his partners used.

Anthropic's update dated December 17, 2024 covered all three routes for batching with Claude. The Message Batches API, which processes large volumes of queries asynchronously at lower cost, was now Generally Available on the Anthropic API, no longer in the public beta of its October 8, 2024 launch. Customers using Claude in Amazon Bedrock could use batch inference. Batch predictions were available on Google Cloud's Vertex AI, but in preview. His own Anthropic API work could move ahead on a generally available feature, while partners on Vertex AI were using a preview.